**Failures that cluster on one variant or one hour**

Before concluding that a prompt variant is weaker, check what its failed cases have in common. A variant in a Claude API eval can look worse than it is simply because it met more transient errors, and the same distortion can attach to a particular time of day. The cause to look for is 429 or 529 responses that the harness left unretried, which then surface as spurious failures.